The "Devices Only" quality checks in Anthropic's clinical-trial-protocol skill (healthcare plugin, anthropics/healthcare on GitHub) apply to research on medical devices. They confirm the device classification (Class I, II or III), the product code and the regulatory pathway: 510(k), De Novo, PMA (premarket approval) or Exempt. They call for 3-5 predicate devices for a 510(k), or De Novo/PMA precedents instead, and for Special Controls if the device is Class II. An Investigational Device Exemption (IDE) risk determination, significant risk (SR) or nonsignificant risk (NSR), needs a rationale, and the clinical data requirements must be understood.